**Q: I approved a custom tool call in Claude Managed Agents, and I'm waiting for a second `agent.custom_tool_use` event telling me to run it. It never shows up. What am I missing?**

No second event is coming. In the beta Managed Agents API, an `agent.custom_tool_use` event with `evaluated_permission` set to `ask` waits for a `user.tool_confirmation` that names the event's id in `tool_use_id`:

```json
{
  "type": "user.tool_confirmation",
  "tool_use_id": "<id of the agent.custom_tool_use event>",
  "result": "allow"
}
```

After allowing the call, your client runs the tool itself and sends `user.custom_tool_result` for the same id, which goes in `custom_tool_use_id`. The original event's id therefore serves for both the confirmation and the result. The server does not emit a new `agent.custom_tool_use` event for an approved call.